# How to Set Up Claude Code on Windows and Report a Problem

These steps take a Windows user from installing Claude Code, Anthropic's agentic coding tool, to reporting an issue with it, following the README of anthropics/claude-code.

**Step 1: Install with the recommended command.** The method recommended for Windows is a PowerShell one-liner that retrieves the `install.ps1` script from claude.ai and runs it:

```powershell
irm https://claude.ai/install.ps1 | iex
```

**Step 2: Use WinGet if a package manager is preferred.** In place of step 1, Windows users can install Claude Code with WinGet:

```powershell
winget install Anthropic.ClaudeCode
```

Teammates on macOS or Linux have a package-manager option of their own in Homebrew, with a differently written package name:

```bash
brew install --cask claude-code
```

**Step 3: Pick where to work.** The terminal is one of three places to use Claude Code. It can also be used in an IDE, and on GitHub it is reached by tagging @claude.

**Step 4: Report anything that goes wrong.** Inside Claude Code, the following command reports an issue without leaving the tool:

```
/bug
```

The alternative is to file a GitHub issue in the anthropics/claude-code repository, whose issue page is https://github.com/anthropics/claude-code/issues. Anthropic writes in the README that it welcomes feedback. If the difficulty is with the installation itself, the Claude Code setup documentation covers troubleshooting, uninstall steps and additional installation options.